While tidying his dotfiles, freelance web developer Olu came across a line in `~/.claude/settings.json` that he no longer remembered adding, and he wasn't sure whether it still did anything or could break an updated Claude Code:

```json
{
  "skipAutoPermissionPrompt": true
}
```

The answer depends on the version. In Claude Code v2.1.353 and later, `skipAutoPermissionPrompt` does nothing, but Claude Code still accepts the key, so Olu can leave it in the file.

On v2.1.352 or earlier, setting this Boolean to `true` skips the one-time terminal notice that appears after you or your organization turns on auto mode, the permission mode that runs without routine prompts while a background classifier checks actions. The key is unset by default and belongs in user or managed settings. A repository can't set it for you.